**Q: Our lab gets data out of instruments as CSVs, Excel sheets and plain text dumps, all laid out differently. Is there something for Claude that turns these into one standard format?**

Yes. The Instrument Data to Allotrope skill for Claude, whose package name is `instrument-data-to-allotrope`, does this conversion. You give it raw laboratory instrument output files, such as CSV, Excel or TXT exports, and it produces one of two standardized results. The first is JSON in the Allotrope Simple Model (ASM) format. The second is a flattened 2D CSV. Your three file types are all among the inputs that the skill is built to take, and it works in both Claude.ai and Claude Code.